A junior analyst on an observability team must build a panel showing where the time goes after someone types a request into Claude Code. She needs to know which records sit at the top and which sit underneath.

In Claude Code's beta tracing, a user prompt that starts a turn opens a root span named `claude_code.interaction`. A span is a timed record of one operation, and the root's children cover the work of that turn:

- `claude_code.llm_request` records an API call.
- `claude_code.tool` records a tool call.
- `claude_code.hook` records a hook execution.

Her panel can start from each `claude_code.interaction` span and break it down by those names. The `claude_code.hook` span requires detailed beta tracing, so she won't see hook spans without it. Tracing is off until `CLAUDE_CODE_ENABLE_TELEMETRY=1`, `CLAUDE_CODE_ENHANCED_TELEMETRY_BETA=1`, and `OTEL_TRACES_EXPORTER` are set.